**Q: Besides re-pausing agents, what else does a database restore roll back on self-hosted Claude Managed Agents that I need to redo by hand?**

Working as an administrator, while sandboxes are still stopped:

- Repeat each forced stop made since the backup.
- Redo other later changes, such as revoking keys.
- Archive each session that ended after the backup.
- Delete again each session that you had deleted.

One more job has a hard deadline. The sessions that you just archived, and any sessions newer than the backup, lose their `/workspace` files after sandboxes start. Copy those files out first, and start sandboxes afterwards.